**`maxConcurrentCalls`**

`maxConcurrentCalls` is a setting on the session tool runner and on the environment worker in the Anthropic TypeScript SDK, added in version 1.16.0 (2026-12-01). A value above 1 lets the calls of different session threads run concurrently, and `null` does the same with no limit. Leaving the setting out keeps the default, in which calls run one at a time.

```ts
maxConcurrentCalls: 4     // a value above 1
maxConcurrentCalls: null  // no limit
```